An esports venue's management bot has long had a custom tool named `computer` that reports on a gaming station. When the developer adds screen control and web browsing for Claude, the request comes back as an `invalid_request_error`, and she suspects the two new entries conflict.

They don't. The Claude API allows the computer use and browser use client toolsets to be declared together in one Messages API request:

```json
[
  { "type": "computer_toolset_20260801" },
  { "type": "browser_toolset_20260801" }
]
```

The conflict is the custom tool. Another tool named `computer` is rejected alongside `computer_toolset_20260801`, and one named `browser` is rejected alongside `browser_toolset_20260801`. Renaming hers to something like `station_status` resolves it. Two entries of the same toolset produce the same error, so each toolset appears once.